Nadia has just approved new colors for her boutique's reports and wants to see them on a page with real content, not only a sample. The brand-style skill in Anthropic's Small Business plugin covers this moment. After an update, it has Claude give one line on what changed and then suggest the natural next step, seeing the look live. Claude is to offer the Monday brief (`/monday-brief`) or "how's the business doing?" (`business-pulse`), so that the first branded page arrives immediately. Two limits apply to these suggestions. Claude may make no more than three offers, and it may never repeat one that the owner declined in that session. If Nadia turns down the Monday brief, Claude is not to offer it again in the session.